The Zoom Apps SDK, the JavaScript library for web apps inside the Zoom client, can be loaded in two ways. The `zoom-apps-sdk` skill in the partner-built Zoom plugin recommends npm for frameworks:

```bash
npm install @zoom/appssdk
```

```javascript
import zoomSdk from '@zoom/appssdk';
```

Its second option, intended for vanilla JavaScript, is a script tag that loads the SDK from a CDN:

```html
<script src="https://appssdk.zoom.us/sdk.js"></script>
```